A team lead inherits a sandbox configuration with two overlapping switches for file rules, plus a protected folder that can also be reached through a link. He needs to know which switch prevails and whether the link is a way around the protection.

In Anthropic Sandbox Runtime (srt), `filesystem.default` set to `"allow"` makes a path that no list names writable, while `filesystem.disabled` is a separate switch. `filesystem.disabled: true` ignores every filesystem list, so entries in `denyRead` and `denyWrite` do nothing under it. When the configuration says `disabled: false` alongside `filesystem.default: "allow"`, `disabled: false` wins over `"allow"`.

As for the link, with `filesystem.default: "allow"` on macOS, a `denyWrite` path also holds through a linked folder, so a write to the protected path by way of the link is still denied there.